At a sports analytics firm, enabling Claude in a newly approved Slack channel and granting it access are separate tickets. The first closes in minutes and the second waits for a weekly batch. Analysts who message Claude in between may start a session before its tools are in place.

In Claude Tag, access comes from Bundles. A Bundle is a named set of access, and a channel may need several. With the Claude Tag API (beta, Claude Enterprise organizations only), turning Claude on in an approved channel has two steps that belong back to back:

1. Set up the channel with `enabled` (`Enabled` in C# and Go) set to `true`.
2. Right after that, attach each Bundle that the channel needs.

The timing is what gives the first session its tools. The firm can merge both tickets into one automated job that takes the channel and its list of Bundles together.